"Baseline" is the second section of a preserved-thinking migration report on the Claude API, and it records three measurements. The first is the share of conversations with a break, meaning an earlier turn was edited and later `thinking` blocks no longer match their conversation. The second is the first-break turn, given as a median and a range. The third is the replayed-thinking coverage of the measured slice of traffic. The workflow applies to models with preserved thinking, including Claude Fable 5.1 and Claude Haiku 5.5.